`structured-outputs-2025-11-13` is the beta header that keeps a request to Claude Opus 5.6 from failing when its body still contains `output_format`. Without the header, that deprecated parameter returns a 400 error. Code from Claude Opus 4.5 or Claude Opus 4.1 should move the value to `output_config.format`, which Ruby writes as `output_config.format_`, Java and PHP as `outputConfig.format`, and C# and Go as `OutputConfig.Format`.